**Our team reaches Claude through Amazon Bedrock, not claude.ai subscriptions. Does that rule out the desktop app on Linux?**

No. The standard sign-in for the Claude desktop app, on Linux (beta) as on macOS and Windows, is a claude.ai subscription or your organization's SSO, but there is an alternative. Using the desktop app with Amazon Bedrock instead falls under Claude Desktop on 3P, so that is the name to look for when you set it up. Claude Desktop on 3P also covers using the app with a Claude API key, Google Cloud's Agent Platform, Microsoft Foundry, or an LLM gateway in place of a subscription or SSO sign-in.